An engineering manager at a retailer has two iPhone codebases, an older one written in Objective-C and a newer one in Swift. Both need Zoom Virtual Agent, and he wonders whether the sample code for one language behaves differently from the sample for the other.

The Virtual Agent iOS reference map in the Zoom plugin, a partner-built plugin in Anthropic's knowledge-work-plugins repository on GitHub, addresses this among its observed sample patterns. It states: "Objective-C and Swift variants expose equivalent bridge behavior." By that observation, the two language versions of the Zoom Virtual Agent iOS samples do the same thing at the bridge, so each of his teams can work from the variant that matches its own language. The statement is the reference map's observation of the samples.